Managing Claude Tag read-only mode, which limits manual Claude Tag changes in claude.ai and Slack, is a task for an organization owner in claude.ai. The Claude Tag API (beta, Claude Enterprise organizations only) has no endpoint that reads or changes the mode, so a pipeline can't enable, disable or check it. The owner uses **API / Terraform read-only mode** on the **Advanced** tab of Claude Tag's **Slack** page: https://claude.ai/admin-settings/claude-tag/channels/slack?scopeTab=advanced.